**Read-only entities in the Zoom GraphQL API**

The Zoom GraphQL API, in beta, lists five entities with no mutations, the operations that change data. Cloud Recordings and Dashboards have full query support. Chat Channels, Groups and Reports have only partial query support. This breakdown comes from the entity table in the GraphQL reference of the Zoom plugin, a partner-built plugin in Anthropic's knowledge-work-plugins repository on GitHub.